The Meeting SDK Web Component View runbook, part of the Zoom plugin for Claude in Anthropic's knowledge-work-plugins repository, carries a warning about naming. It says: "SDK/API names can drift by version; validate current names against docs/raw-docs before release." A name that worked in one version of the Zoom SDK or API may therefore differ in another. The runbook's source checkpoints include the official docs at https://developers.zoom.us/docs/meeting-sdk/web/ and raw docs kept in the repository under `raw-docs/`.